# How to move a slow video-rendering tool to async results on the Claude Messages API

Suppose an assistant on `claude-opus-5-6` has a custom `render_video` tool that takes minutes. Async tools let the application acknowledge the call immediately and send the output later, while Claude goes on working.

1. **Leave the tool definition alone.** No property marks a tool as async. Declare the wait tool from the conversation's first request, since requests containing running or late results need it: `{ "type": "wait_20261101", "name": "wait" }`.
2. **Pick a rule for each call.** You can treat every `render_video` call as async, go async only when a render is unfinished after a few seconds, or add your own input, such as `run_in_background`, and let Claude decide.
3. **Set `status` to `"running"` on the first result.** No other value opens the call to more results. If you omit the field, the result is final regardless of its wording, and the call accepts nothing afterward.
4. **State that work continues, and identify it.** A job ID matters when another of your tools accepts one, for instance a tool that cancels a render.

```json
{ "type": "tool_result", "tool_use_id": "toolu_01", "status": "running", "content": "Render job r-204 is still running." }
```

5. **Keep that first block brief.** Text that sounds like an outcome can lead Claude to consider the call finished. Exclude text from sources you don't control, such as a third-party renderer's messages.
6. **Deliver output in late results.** A late result is a later `tool_result` with the same `tool_use_id`. When several renders overlap, put the job ID in each one, which can help Claude match output to its call.